**Q: Before I add the Monta EV charging plugin to Claude, I'd like an inventory. What skills and commands come with it?**

The Monta plugin in the Claude marketplace includes four skills and six commands.

The skills are `monta-api` (core knowledge of the Monta API), `monta-charger-troubleshooting` (asking Monta AI why a charge point is failing), `monta-charging-operations` (step-by-step workflows for operators) and `setup` (connecting Claude to the Monta API and verifying the connection).

The commands are `/charge-point`, `/charge-points`, `/charger-report`, `/charges`, `/diagnose` and `/help`. They cover a single charge point, a list of charge points, the charger report, recent charging sessions, failure diagnosis and an overview of the plugin, in that order.